Do the `messages` of your Claude Messages API request contain a block that compaction on demand returned? The answer picks the way to shorten a conversation with running or late async results. If they don't, compaction at a token threshold does the job. If they do, the API refuses the threshold method, and the async calls must become ordinary calls, each with one final result, before the `compaction` parameter works again. Sending the parameter sooner returns the 400 error `` `compaction` cannot be used with a running or late `tool_result` ``.